Datadog and PostHog support Workload Authorization Grant (WAG) in their MCP servers, according to Anthropic's announcement of December 8, 2026. WAG is an open standard built on OAuth under which each agent gets its own short-lived credential from its platform. An MCP server accepts WAGs so that agents can take actions in it, with every request tied to a specific agent.